Some `chan_` IDs in a project report may never get a label. Private projects, deleted projects, and unnamed projects come back without a name in the Usage and Cost Analytics API on Claude Platform (project reports are in beta, header `analytics-usage-cost-2026-08-24`). The missing name is `null` in the response, which Go shows as `""`, Java as `Optional.empty()`, Ruby as `nil`, and Python as `None`. To look up a `chan_` project's name, read `project_name` (Java and PHP: `projectName`; C# and Go: `ProjectName`) from Get Project Usage rather than calling Get Chat Project Usage.